**`sandbox.network.deniedDomains` and `/ship`**

`sandbox.network.deniedDomains` is a Claude Code setting that can stop the web API calls made to GitLab, Bitbucket, or Azure DevOps for the `/ship` and `/steward` pull request commands. Add the host's name to it, without a port. The entry has a second effect: `/ship`'s commit and push stop as well. It doesn't cut off all traffic, because git commands that Claude Code runs itself still contact the host.